**Near-miss review: two buckets in one Enterprise Frontier Safeguards request**

**Summary.** An illustrative company was preparing to offer Enterprise Frontier Safeguards (EFS) to customers on Claude Platform. A reviewer stopped its Go setup script before it ran.

**What was wrong.** The script created the EFS workspace with the Admin API. It set `SafeguardsStorage` to one bucket and `TranscriptsStorage` to another. Those are the Go and C# names for `safeguards_storage` and `transcripts_storage`; Java and PHP use `safeguardsStorage` and `transcriptsStorage`. Both fields have to be set to the company's bucket. When they name different buckets, Transcripts (readable copies of prompts and responses) and Safety Cases might not arrive.

**A fix that was rejected.** The author proposed pointing both fields at a bucket that the company's internal organization planned to use for its own customer-owned storage. After a bucket is attached, no other Anthropic organization can use it for customer-owned storage, so that choice would have locked the internal organization out. The team used a bucket reserved for the customer-traffic organization.

**A second gap.** The script sent requests straight after creation, with no checks. Test requests belong after Anthropic approves the company's first user profile, and no profile had been approved.

**Actions.**

1. Set both storage fields from one variable.
2. On the Workspaces page, confirm that **Case review by** in the side panel reads **My organization** or **My organization (approved user profiles only)**.
3. Get the first user profile approved, either by onboarding the first customer or by using one user profile for the whole application, and only then test.
4. Hold real traffic until the bucket change is confirmed, because Sealed Safety Data might reach Anthropic-managed storage before that.